# Two engineers discuss a math-tutoring app's Claude API bill

**Ines:** Thinking and tool calls account for most of what we spend on the Claude API, and our eval passes with room to spare. I want to move to a cheaper model tier today.

**Tobias:** That is the third step. With that profile and that headroom, we lower `effort` first. After that we check whether a newer model exists in the tier we already use. Dropping a tier comes once both have been tried.

**Ines:** Then let me cut `effort` to the bottom and see what happens.

**Tobias:** One notch, then the eval, then a decision about the next notch. Each of these moves trades capability directly for cost.

**Ines:** Suppose we do end up a tier lower. Can we carry over the `effort` value we settled on?

**Tobias:** No. The new model gets its own sweep of `effort`, again a notch at a time against the eval.

**Ines:** Most questions are routine arithmetic, and only a few are proofs. Does that suggest something else?

**Tobias:** It suggests the advisor tool. A cheaper model acts as the driver, handles the routine work, and consults on the hard cases. The condition is a cheap signal that gates the consult. Our exercises carry a topic tag, which might serve. For untagged free-form questions we have no such signal, so the driver would have to recognize a hard problem on its own, and that is the case for skipping the pattern or treating it warily.

**Ines:** That leaves several candidates. How do we pick one for cutover?

**Tobias:** We plot every configuration as score against cost per task. The Pareto frontier is the set of points that no other configuration beats on one axis without losing on the other, and the cutover decision is read from it.